At an Anthropic Labs team offsite, an idea pitch session turned into an unplanned test of one designer's side project. Everyone attending used the tool to assemble slides, many of them doing so mid-meeting while waiting to present. According to its builder, Nate Parrott, that was what persuaded the Labs team to assign staff to it and treat it as a real project. The tool was Claude Design.